After a redesign moved several menus, Beatriz found that the steps in a popular setup guide no longer match the screens. She handles customer education and is deciding between fixing that page and starting a fresh one.

The `/kb-article` skill in the customer-support plugin of Anthropic's knowledge-work-plugins repository lists four cases for updating an existing knowledge base article. One is that the product changed and the steps need refreshing, which is her situation. Another is that the article is mostly right but missing a detail. A third is feedback indicating customers are confused by a specific section. The fourth is that a better workaround or solution was found. Since the redesign is a product change that left the steps out of date, Beatriz revises the existing guide.